**Q: I looked for an MCP App's CSP on the tool itself and found nothing. Where does the MCP Inspector's `--app-info` get it, and what else comes back?**

For an MCP App (a tool that carries a UI widget), `csp` and `permissions` live on the UI resource rather than on the tool. The same holds for `domain`, when the resource declares one. The MCP Inspector CLI's `--app-info` flag therefore reads that resource, and it never calls the tool. The output is one JSON line on stdout, expanded here:

```json
{
  "hasApp": true,
  "toolName": "get_pros",
  "resourceUri": "ui://pros/view.html",
  "csp": { "connectDomains": ["https://api.example.com"] },
  "permissions": { "clipboardWrite": {} },
  "prefersBorder": true,
  "resourceMimeType": "text/html;profile=mcp-app"
}
```